**Questions and answers: sending an already linked customer back to the approval page**

These answers cover Linked billing, the beta Claude Platform OAuth feature that bills Claude API requests to a customer's Claude organization. A *connection* joins that organization to one of your user profiles, and the *code exchange* is the step after approval that returns a connection ID and OAuth tokens.

**When does an approval count as approving again?**
It counts whenever you send a customer to approve for a user profile that already has a connection. The outcome of the code exchange is set by two things: the scopes on the existing connection and the scopes in the new approval.

**The connection has `billing:attribution`, and we asked for exactly that again. Is the old connection replaced?**
No. The exchange hands back the connection ID you had before, along with a new access token. Save the new access token.

**Can we get fresh tokens the same way when the connection has `billing:attribution offline_access`?**
No. Repeating those scopes makes the exchange return `invalid_grant`, and the connection is left as it was. New OAuth tokens require unlinking the customer and having them link again.

**What if the new approval asks for different scopes?**
A change of scopes, for example adding `offline_access` to a connection that had only `billing:attribution`, ends the earlier connection together with its OAuth tokens. The exchange makes a new connection under a new ID, and you store both that ID and the new OAuth tokens.

**Which case changes the stored connection ID?**
Of these three cases, only the change of scopes does.